"Scaling agentic coding across your organization", a guide from Anthropic, lists six ways that teams quantify the impact of agentic coding beyond counting lines of code. In the guide's order they are sprint throughput, time-to-completion, migration acceleration, developer satisfaction surveys, onboarding speed and cross-team collaboration. The list appears in the chapter "Measuring ROI", where ROI stands for return on investment.